Drivers using a street-parking phone app can log in with their Claude account. Usually the redirect at the end brings the app to the front. On one tester's phone, the same address loads as a web page, and the developer wonders whether that page should finish the login.

It shouldn't. In Sign in with Claude, a beta service, a mobile app can use its own HTTPS redirect URI that opens the app, which then receives the callback and checks `state` and `iss` on the device that began the sign-in.

The server behind that URI has a job only when the URI opens in a browser instead of the app. It discards the one-time code and redirects to an error page. It doesn't relay the result to the waiting app, and the driver is never allowed to paste the code into the app.